Someone automating a community garden's plot sign-ups in Python has Claude answering in a fixed JSON shape. Printing the whole response shows the data, yet she can't work out how to get a dictionary from it.

With Claude's structured outputs and `client.messages.create()`, the JSON that conforms to the schema arrives inside the response's text content block, as text. She picks the block whose `type` is `"text"`, then parses its contents with `json.loads()`:

```python
import json
import anthropic

client = anthropic.Anthropic()
response = client.messages.create(
    model="claude-opus-5-6",
    max_tokens=1024,
    messages=[{"role": "user", "content": "Mara would like plot B4."}],
    output_config={"format": {"type": "json_schema", "schema": {
        "type": "object",
        "properties": {"gardener": {"type": "string"}, "plot": {"type": "string"}},
        "required": ["gardener", "plot"],
        "additionalProperties": False,
    }}},
)
text = next(block.text for block in response.content if block.type == "text")
signup = json.loads(text)
```

After that, `signup["plot"]` works like any other dictionary lookup.